Free month credits toward the Max plan could be applied for an iOS user only after that user's App Store subscription to Claude was canceled. A winner who subscribed through iOS therefore had to cancel first, and the credits followed. This order of steps was a condition of the Claude 4 Invite Contest, in which the prize for referring new users was four months of the Max plan.